**Q: I heard newer organizations skip the Always allow restriction on Claude's Microsoft 365 connector. Can I just remove it and add it back?**

That usually won't work. Removing and re-adding the connector usually keeps your organization's original install date, so it usually doesn't change whether the limit applies.

The limit stops Team and Enterprise users from choosing Always allow (Claude acts without asking) for 11 tools that send email, change calendar events, set automatic replies, or send Teams messages. Organizations that added the connector for the first time after November 9, 2026 are exempt, unless they have enabled HIPAA. In exempt organizations, admins can set each of the 11 tools to Always allow, Always ask (previously called Needs approval), or Blocked, as for any other write tool.